Raised effort, set through `output_config.effort`, helps put thinking into assistant turns when recording a capture made specifically to test an application against preserved thinking on the Claude API. On Claude Fable 5.2 the value to use is `"max"`. The alternative is to drive the conversations with tasks that need reasoning. With either method, leave the rest of each request exactly as production sends it.

```json
{"output_config": {"effort": "max"}}
```